**Q: We never touched the new Support contacts setting in Claude Enterprise. Did our Admins lose the ability to reach a person at Anthropic?**

No. The launch default for the Support contacts setting, which decides who can open tickets with Anthropic's human support team, was the feature turned on with Always include Admins and Owners checked. That default preserves existing behavior: your Admins and Owners keep human support access without any configuration work. Other users get AI support unless you add them to a designated group. You only need to act if you want something different, such as giving another group human support or unchecking the box to remove access for Admins and Owners.